**Q: Should we pause QA while Anthropic looks at our Sign in with Claude submission?**

There's no need. Once you submit an OAuth app for Sign in with Claude (beta) from the Claude Console, its status becomes **In review**, and your test users can still sign in during that time. The exception to that status is an app that Anthropic approves at once.

For the result, watch the inbox of whoever published the app, because Anthropic usually emails that person. If a teammate clicked **Submit for review**, ask them to look out for the message. The outcome is either **Active**, which opens sign-in to any Claude user, or **Not approved**, which keeps it to test users.